To learn whether the Model Context Protocol (MCP) needs a new extension or a protocol improvement for scientific and engineering workflows, the community first collects real use cases. Practitioners from both research and industry supply them, and the gaps they reveal may result in new working groups being formed. This gathering and gap-finding is the mission of the MCP Scientific Computing Interest Group.